**Can I rescue a half-finished script by nudging the thread? It failed as it was starting up again and now reports `retries_exhausted`.**

Nudging won't save it. In a Claude Managed Agents (beta) session with async tools, this state follows an `exhausted` error (a `session.error` whose `retry_status` type is `exhausted`) from outside a model request that came at the restart, after you answered the last waiting call or after the server resumed its work on a `running` thread.

The scripts are open at the idle event, but the server ends every one of them when the thread next runs. Scripts that wait on you are ended too; the usual protection for them doesn't apply here. Their open calls get closed with results that have `is_error` set to `true`.